**How server-side agent turns end up in your application's trace**

Agent turns in Claude Managed Agents run on Anthropic's side, yet their OpenTelemetry spans can appear in the same trace as your own handler code. The link is the `traceparent` header that the Claude SDK adds to each request: the Claude API reads it and parents its spans under the SDK's span. On the SDK side, each Sessions API request yields a single span of kind CLIENT, with names such as `anthropic.sessions.events.send`, `anthropic.sessions.events.stream` and `anthropic.sessions.create`. Receiving the turn spans requires a Console destination on the Claude API. Both SDK and API tracing are beta features whose span names may change.